Text from an allowed upload can reach an organization's AI security server even when file content sharing is disabled in Claude Enterprise Inference hooks. The route is the prompt frame, the message sent for each prompt check, which may include text extracted from the file. **Send file content** (part of the beta file checks) doesn't control that route; **Check prompts and tool calls**, on by default, does. Switching it off has a cost: the server stops receiving members' prompts, tool calls, and text that apps place in messages, so all of those go unchecked by it.